**Before I ship my Zoom webhook receiver, is there a short security checklist I should run through?**

The partner-built Zoom plugin in the anthropics/knowledge-work-plugins repository lists four security best practices in its webhook verification reference:

1. **Always verify signatures.** Zoom sends the request signature in the `x-zm-signature` header.
2. **Check the timestamp to prevent replay attacks.** A replay attack resends a previously captured request, and the timestamp arrives in the `x-zm-request-timestamp` header.
3. **Use HTTPS endpoints only.**
4. **Keep the webhook secret secure.** That token is the HMAC key for both URL validation and request signatures.

The plugin's sample `verifyWebhook` function puts the timestamp into the hashed message but does not test its age, so you have to add that check yourself.